**What caveat should the AI Governance plugin's skills add when they quote an AI-law deadline?**

The AI Governance Currency Watch, a reference file in the ai-governance-legal plugin of Anthropic's anthropics/claude-for-legal repository, supplies the wording. When a skill cites an effective date, threshold or obligation in AI law, it should note: "AI law is moving fast — this date/rule may have changed since my training. Verify at [source]. See `references/currency-watch.md` for the live list." The note does three jobs. It warns that the date or rule may have changed since training, it names a place where the point can be checked by filling in the bracketed source, and it directs the reader to the watch file.